**Q: In the LSEG plugin's `/analyze-bond-rv`, doesn't the credit spread curve come out of the same `interest_rate_curve` call as the risk-free curve?**

No, a separate tool supplies it. The `/analyze-bond-rv` command in the LSEG Financial Analytics Plugin uses `interest_rate_curve` for the risk-free yield curve in step 3, and then calls `credit_curve` in step 4 to get the credit spread curve. The `credit_curve` work has two parts: Claude is told to search by country/issuerType first and then to calculate. The spread read from that curve at the bond's matching maturity is what the command subtracts from the bond's G-spread to obtain the residual spread used for the rich/cheap call.